**Q: When Doppel's email detection gets something wrong, how long does a fix take?**

A fix can be created and tested within hours, according to Anthropic's case study on Doppel, the phishing defense platform. The same work once took days, weeks or months. The speed comes from Doppel's self-healing loop, a system in which Claude diagnoses a detection miss and proposes a change, a separate Claude validator checks that the change generalizes beyond the example, and the change is scored against Doppel's evals before a person signs off. Fixes then reach production in daily releases.